**I'm porting my compaction code from TypeScript to the Python Claude Agent SDK. I assumed I'd pass `continue` and read `message.compact_metadata`. Is it the same?**

The names differ in Python. The option is `continue_conversation=True` on `ClaudeAgentOptions`, and the metadata is read from `message.data`. Run one `query()` to build history, then send `/compact`, which summarizes the older messages, from the same async function:

```python
from claude_agent_sdk import query, ClaudeAgentOptions, SystemMessage


async def compact():
    # Call after an earlier query() has built history
    async for message in query(
        prompt="/compact",
        options=ClaudeAgentOptions(continue_conversation=True, max_turns=1),
    ):
        if isinstance(message, SystemMessage) and message.subtype == "compact_boundary":
            print(message.data["compact_metadata"]["pre_tokens"])
            print(message.data["compact_metadata"]["trigger"])
```

A `SystemMessage` with subtype `compact_boundary` arrives only when compaction ran. Its `pre_tokens` value is the token count before compaction, and `trigger` is, for example, `manual`.